Two people at the same agency want Claude to learn a client's brand. Nadia has a folder of logos and a guidelines PDF for a hotel chain. Femi's client, a fintech app, keeps its tokens and components in a code repository.

Both start a design system, Claude's reusable record of a brand, the same way: in the message box, + menu, Design system, New design system. Two choices follow. Nadia picks Using Claude, which opens an empty design system beside a new conversation, where she can upload brand files, pull from connected tools or describe the brand. Femi picks Using Claude Code, which is meant for a design system that already exists in a code repository. Claude Code reads the repo's tokens and components. Design systems are in beta for Pro, Max, Ultra, Team and Enterprise plans and aren't on Free.